Urban planner Clara asks Claude to sketch a map and a chart in Claude Desktop on third-party (3P), version 20.3155.0. The result appears without its map and with the wrong lettering, and her IT contact suspects blocked downloads.

In Claude Desktop 20.3155.0 or later, the Drawings feature loads libraries, maps, and fonts from outside sites, where `allowedEgressHosts` allows these sites. That key is the agent egress allowlist, which is separate from the corporate perimeter firewall. A host that the key allows is still unreachable if the firewall blocks it, so IT checks both places for these hosts:

- `cdnjs.cloudflare.com`
- `cdn.jsdelivr.net`
- `unpkg.com`
- `esm.sh`
- `fonts.googleapis.com`
- `fonts.gstatic.com`

On the firewall, each one is a hostname rule for HTTPS on port 443.